**Q: I'm writing the eval runner for `/claude-api hillclimb`. Which files is it responsible for per round? Do I need to emit `scores.tsv`?**

For each round of changing your Claude-powered app and rerunning the eval, write three outputs into that round's `vN/` directory:

```
vN/results.jsonl              per-case results
vN/summary.json               the aggregate
vN/traces/<id>_rep<k>.json    every case's transcript
```

In the trace file name, `<id>` is the case and `<k>` is the repetition number.

Don't emit `trajectory/scores.tsv`. The report builder regenerates it from those files, and that holds for both the full and the lite builder. The runner doesn't write it.